Cache writes on Claude Fable 5.1 carry a premium over ordinary input. Regular input tokens cost $10 per million tokens (MTok). Storing tokens in the prompt cache costs $12.50 / MTok for a 5-minute write, which is $2.50 above the base rate, or $20 / MTok for a 1-hour write, which is double it. Cache reads go the other way: $0.25 / MTok on this model. The read price is specific to Claude Fable 5.1's rates, since cache read pricing differs from one Claude model to another.